**Canary-style release for an agent: possible in Claude Managed Agents? I want a few sessions on the new version and the rest on the old.**

Yes, through version pinning. When you create a session (an agent instance in an environment) in Claude Managed Agents, which is in beta, `agent` can be an object with `type: "agent"`, an `id` and a `version`. That session runs exactly the version named, so you can stage new versions independently. Your code chooses the number for each session. In Python, assuming the agent has versions 1 and 2:

```python
version = 2 if use_new_version else 1

session = client.beta.sessions.create(
    agent={"type": "agent", "id": agent.id, "version": version},
    environment_id=environment.id,
)
```

Avoid the bare ID string for the group that should stay behind, because a string always creates the session with the latest agent version.